Pausing a campaign is described in the ad-manager skill's Change Playbook, part of Anthropic's small-business plugin, as the safest change and the one owners most want. It still goes through an approval gate, where the owner gives an explicit yes, because a pause stops lead flow. The playbook adds a specific warning for Claude: never pause the only campaign producing results, even if it looks expensive, without saying plainly that it is the only one working.